Someone who wants a short digest of a chief executive's weekly update emails, centered on the key initiatives and decisions in them, has a model to follow in the email-agent demo of the Claude Agent SDK demos repository (`anthropics/claude-agent-sdk-demos`). Version 2 of that demo's actions design, which covers one-click operations offered in chat, gives a TypeScript example template for this job. Its display name is "Summarize CEO Weekly Updates", its id is `summarize_ceo_weekly_updates`, and its file is `agent/custom_scripts/actions/summarize-weekly-updates-from-ceo.ts`.